On his Mac, an infrastructure engineer routes sandboxed traffic through a proxy that intercepts TLS and signs with its own certificate authority. His `terraform` and `kubectl` commands can't verify certificates inside the sandbox.

Anthropic Sandbox Runtime (srt) addresses this case with `enableWeakerNetworkIsolation`, a boolean that defaults to false. It allows access to `com.apple.trustd.agent` in the macOS sandbox. Go programs such as `gh`, `gcloud`, `terraform` and `kubectl` need that access to verify TLS certificates when `httpProxyPort` is used with a MITM (man-in-the-middle) proxy and a custom CA.

```json
"enableWeakerNetworkIsolation": true
```

The srt README attaches a security warning to the option: enabling it opens a potential data exfiltration vector through the trustd service. The engineer gets working certificate checks for his Go tools and accepts that opening in exchange.